A patent-search service offers customers a standard tier on Claude Sonnet 5.5 and a premium tier on Claude Opus 5.5, and its developer needs a rate card for both.

At list prices, Claude Sonnet 5.5 costs half of Claude Opus 5.5 on every line. This Python snippet holds the USD prices per million tokens:

```python
PRICES = {
    "Claude Sonnet 5.5": {"input": 2, "write_5m": 2.50, "write_1h": 4,
                          "read": 0.10, "output": 10},
    "Claude Opus 5.5":   {"input": 4, "write_5m": 5, "write_1h": 8,
                          "read": 0.20, "output": 20},
}
```

The two write lines cover storing a prompt prefix in the cache for 5 minutes or 1 hour, and the read line covers reusing it. Keep a separate row per model, since cache-read prices differ and no single figure holds for all models. Halved token prices do not settle the model choice either: compare the tiers on cost per completed task.